Upgrading a billing member to Workspace Admin is the only workspace role change that Claude Platform allows for people who hold the organization admin or billing role. Taking an organization admin out of a single workspace is not possible, and the same holds for a billing member. An administrator who wants to alter such a person's workspace access in some other way starts by changing the organization role, since admin and billing are what fix that access in place.